`credential_auth_required` is returned by the Claude Tag API (beta, Claude Enterprise plans) when a request must also include a credential's secret. A credential belongs to a bundle and lets Claude call a service without seeing the secret. An update needs the secret when it adds a host or changes a setting in `auth`. For a `bearer` credential, the secret goes in `auth.headers`, and you send every header the credential needs because the new list replaces the old one:

```json
{
  "auth": {
    "type": "bearer",
    "headers": [
      {"name": "Authorization", "value": "Bearer $NEW_BILLING_API_KEY"}
    ]
  }
}
```